All Claude plans had web search globally as of June 3, 2025, whereas Anthropic's May 1, 2025 announcement had offered it on paid plans. The June update, labeled "Expanded availability," also listed five plans for two other features: Pro, Max, Ultra, Team and Enterprise. Those features were Research, Claude's report-producing capability, and Integrations, the way to connect apps and tools to Claude.